An elevator-servicing firm's fault-history assistant runs in three places. A developer reissued the certificate for the busiest one and checked it against the trust file that was already on the laptop.

Two things need fixing. To move a Claude Enterprise MCP tunnel with a supplied server certificate onto a new certificate authority (CA), renew the server certificate from the new CA on every install. The other two installs count as much as the busy one: when an Owner revokes the old CA, requests fail immediately on any install still using it, until the CA is added again or replaced.

The check also has to use the new CA's `ca.crt`, the one saved in a new directory when the CA was created, not the old file. This step comes after an Owner has added the new CA to the tunnel.